Autocomplete in a developer's editor lists several Claude models, but Claude Opus 5.6 isn't one of them. She is building a home-renovation quote tool on the Messages API, and the project refers to models through the SDK's predefined names instead of typed strings.

Those predefined names are SDK constants, and her installed release is too old to have this one. Updating to the latest version of her SDK provides the constant for Claude Opus 5.6, whose Claude API model ID is `claude-opus-5-6`.

The size of the update decides whether more work follows. If the latest release is a new major version of the SDK, she must also migrate to API version `2026-10-21`. It is worth comparing the installed and latest version numbers before scheduling the change, so the API version migration is planned alongside it when it applies.